**Why can't I attach old or encrypted files since we turned on label blocking?**

*We only blocked one Purview label, so I figured everything else was untouched. Now an Office 97-2003 file won't attach, and an encrypted doc is blocked in Word for the web.*

One blocked label is enough to trigger these limits. While an organization on an Enterprise plan blocks at least one Microsoft Purview sensitivity label, Claude for Excel, PowerPoint, and Word does not accept Office 97-2003 files or encrypted files as attachments. Encrypted documents opened in Word and Excel for the web are blocked too, because Office for the web does not let Claude read the label. For those documents, open them in the desktop app.